**Keeping controls and candidates on one mode**

Controls and candidate binders should be run in the same kit mode, with the choice written into the `TOOLS.md` tool file, according to Anthropic's Binder Gauntlet guide. Leaving the mode unspecified usually means `fast`, which is quicker than `exact` but carries small documented numeric differences. For identical outputs at higher speed there is `exact`, and `off` runs the tool unmodified. An input too large for those settings calls for `big`, the lowest in GPU memory use. Some kits lack some of these four modes, which belong to the `uplifting-biomolecular-modeling` release.